**I hit "Create project" in Claude Security a while ago and it's still going. Do I have to keep this tab open, and will I need to rerun it after every commit?**

No on both counts. When a Project is created, Claude reads the code, writes a threat model, and runs a deep baseline scan. That first scan can last several minutes or several hours, depending on how big the repositories are, and you are free to leave the page while it runs. Once it is done, Claude checks for new commits and keeps scanning for vulnerabilities continuously. Claude Security is a beta feature of Claude.ai for Claude Enterprise accounts.